**The `inline-tools-2026-09-15` beta header**

`inline-tools-2026-09-15` enables tool definitions inside a Claude API message. With this beta header set, a mid-conversation system message (`{"role": "system"}`) can hold a `tool_addition` block that adds a tool or changes a tool's definition, while the tools sent at the start remain unedited. Two conditions apply: the model has to support mid-conversation system messages, which excludes Claude Sonnet 5, and the platform has to accept the header. Using it does not guarantee a prompt cache hit, because some cases still produce a miss.